The founder of a small scheduling startup is building a Zoom app with Rivet that customers install through User OAuth. She has to tell her code which address the install process returns to, and she is unsure what to call the setting or where the address is recorded.

The setting is `RIVET_REDIRECT_URI`. In the partner-built Zoom plugin for Claude, the Rivet SDK reference defines it as the redirect URI for the install/callback flow. Only User OAuth needs it, so it matters for her app, while an integration that does not use User OAuth can leave it out.

She finds the value in the Zoom App Marketplace under OAuth settings -> Redirect URL, then places it in `.env`. The reference's example uses a development host placeholder and port 4002:

```env
RIVET_REDIRECT_URI="http://YOUR_DEV_HOST:4002"
```